Not everything that Claude Platform can do is part of the standard API yet. New model capabilities and experimental features may be reachable earlier, and the means of access is a beta header. For instance, reasoning between tool calls (interleaved thinking) on Claude Opus 4.5 or Claude Haiku 4.5 in the Messages API depends on the beta header `interleaved-thinking-2025-05-14`, alongside extended thinking, which is deprecated.